**Where the valuation inputs come from in the initiating-coverage skill**

The discounted cash flow work in Task 3 of initiating-coverage, a skill in the equity-research plugin of Anthropic's anthropics/financial-services repository, combines company figures from a financial model with market figures for the discount rate.

Company figures come from the model built in Task 2 (Financial Modeling). An input check first establishes that this model exists, where its file is, and that its projected financials are accessible. Required contents are five years of projected free cash flow, revenue and EBITDA projections, terminal year metrics, and debt, cash and share data. If any of this fails, Task 2 is completed before the valuation proceeds. Step 1 then extracts revenue, EBITDA, EBIT, tax rate, depreciation and amortization, capital expenditure and change in net working capital for 2025E-2029E. It also takes current total debt, cash and equivalents, net debt (debt less cash) and diluted shares outstanding, plus the revenue CAGR and terminal margin of the bull, base and bear cases.

Market figures feed the weighted average cost of capital. Cost of equity follows the capital asset pricing model (CAPM), Risk-Free Rate + Beta × Equity Risk Premium. The first term is the current 10-year Treasury yield, to be checked, with 4.0-4.5% as of late 2024 given as an example. Beta is the company's, from Bloomberg/FactSet, or a peer average, and the premium is the 5-6% historical average.

Cost of debt is the implied bond yield or current borrowing rate; for private companies it is the risk-free rate plus a rating-based credit spread. The after-tax cost is the pre-tax cost × (1 - tax rate).

Weights rest on market values, not book values. Equity E is share price × shares outstanding, debt D is total debt (book value if bonds are not traded), and V = E + D gives weights E/V and D/V.